**No Connect option for a plugin server in Code**

*Claude Desktop on 3P, in Code. Plugin's MCP server needs OAuth. Can't click Connect. Why?*

In Code, **Connect** is available only while a local Code session that loads the plugin is running. Start such a session, then go to **Plugins**, select the plugin, find the server's row under **Connectors**, and click **Connect**. The message "Open a Code session that loads this connector, then try again" has the same fix.

This sign-in covers local Code sessions. Tasks, chats, and scheduled tasks in the Claude tab use a separate sign-in to the plugin's remote MCP server, which each user makes outside Code.